Why would a plan say "create" the first time and show an update the second time for the same agent file? The first approved run wrote a lockfile named `claude-lock.json`, and later runs use it to target the Claude API resources that already exist. For that reason you commit the lockfile once the plan is approved. The command behind this cycle of describing, running, approving, and committing is `ant apply`, part of the `ant` CLI from version 1.30.0.